**Safety Case delivery for end customers with their own key and bucket**

A Safety Case is what appears when automated review in Enterprise Frontier Safeguards (EFS, beta) finds possible misuse. On Claude Models on Google Cloud (Google managed), its destination depends on who holds the storage. For an end customer holding their own key and bucket, which the platform sets on that customer's user profile with the beta data controls API, the Safety Cases are delivered to the end customer's bucket.